React Aria is a listing in the Claude marketplace on claude.com, found at https://claude.com/marketplace/plugins/react-aria. Its stated purpose is to "Build accessible UI components with React Aria." What the plugin supplies is a set of tools for browsing the React Aria documentation. The listing page carries an "Add to Claude" link, which opens in a new tab.